`--event-delta` in the CLI, `event_deltas[]` in curl, `eventDeltas` in Java and PHP, and `EventDeltas` in C# and Go are all spellings of one parameter in Claude Managed Agents (beta), `event_deltas`. A stream connection uses it to opt in to event deltas, which are previews of events being generated. Session-level and per-thread connections can both opt in. The previews are stream-only, and the server never persists them to the session's event history.